**Limited access, the default network level**

**Limited access** is the network access level that a new Claude Tag environment defaults to. An environment is what Claude's sessions run on, and its network access setting is one way a host gets allowed. With this default, a fresh setup can reach a documented set of package registries and developer hosts before an admin has configured anything. To narrow it, pin an environment with a stricter level, such as **No access**.